A lecturer preparing a graduate course on bank risk wants students to compare several ways of estimating portfolio losses, then test those estimates against what happened. He is looking for something usable from Claude that handles both halves of the exercise.

The `pyvar-market-risk` skill, included in the Pyvar Market Risk plugin in the Claude marketplace, names both in its listing. For estimation, the listing gives three kinds of VaR (value at risk): historical, parametric and filtered. It also lists Expected Shortfall, stress tests, Greeks and P&L (profit and loss) attribution. For the testing half, it lists Basel backtesting and names the traffic light approach among the methods. Going by the listing, the lecturer can build the comparison on the three VaR variants and the follow-up on traffic light backtesting. The skill runs these functions on the live pyvar.com API.